A junior consultant keeps a ritual for every new slide: duplicate an old one from the client's file, delete its text, and paste in fresh content so the fonts and colors stay right. It works, but it takes up his evenings.

Claude for PowerPoint, an add-in generally available on Pro, Max, Team and Enterprise plans, can build those slides for him. He opens PowerPoint with the client or corporate template already loaded and then describes what he needs, for example: "Add an executive summary slide using the one-column content layout." A larger request works the same way: "Create a market sizing section, 3 slides covering TAM, SAM, SOM with supporting visuals." Claude generates the slides with the correct layouts, fonts and colors from the slide master and respects the template's formatting rules. The order matters: the template goes in first, and the request comes second.